Anthropic's 2025 Economic Index is an analysis of more than 3.5 million anonymized Claude conversations, carried out to understand how AI is being used across industries. It found that enterprises were moving beyond experimentation toward systematic deployment. Usage was concentrated in the areas where AI capabilities are strongest and organizational barriers are lowest.